**Why a Claude Managed Agents session forgets, and how memory stores change that**

By default, a Claude Managed Agents session begins with a fresh context. Whatever state the agent accumulates while it works disappears when the session ends. An agent that learned on Monday that a team writes dates in ISO-8601 will not know it in a new session on Tuesday unless something outside the session holds that knowledge.

Memory stores, a beta feature, fill that role. They let the agent carry information from one session to the next: user preferences, project conventions, prior mistakes, and domain context.

A memory store is a collection of text documents, optimized for Claude and scoped to a workspace. Attaching one to a session mounts it as a directory inside that session's sandbox. The agent reads and writes the directory with the file tools that it uses everywhere else in the filesystem.

Two further pieces make the arrangement work. First, the agent has to learn that the directory exists. The platform handles this by automatically adding a note to the system prompt for each mount, describing it and telling the agent where to look. Second, the agent has to be able to act on the directory. These interactions require the agent toolset, so the developer must enable it when creating the agent.

The plain mount describes the general case. Self-hosted sandboxes use a synced copy of the store, and on Amazon Bedrock the agent uses service-run memory tools and has no mounted directory.